**Our MCP server authenticates through Stytch, and a big customer wants staff to use their workforce login instead of clicking through a consent flow for our server. How does Stytch fit in?**

Stytch plays the accepting role in MCP Enterprise-Managed Authorization, and that role is listed as Available. The customer's workforce identity provider issues an ID-JAG (Identity Assertion JWT Authorization Grant) to the employee's MCP client. Connected Apps in Stytch B2B projects then exchange that ID-JAG from the external workforce IdP for a Stytch access token through the JWT bearer grant.

The documented support applies to B2B projects. The employee's MCP client must also support the extension, which is opt-in and never active by default, and support varies by client.